`document-format.md` in Anthropic's Small Business plugin names two cases where a real file is produced even under an HTML-only preference. The first is e-signature routing through DocuSign, which needs an actual document to attach. The second is a destination that only accepts a file, such as a job board's upload field or a funder portal's submission format. Claude is told to state the reason plainly and once. The file's sample line for DocuSign is: "This one still needs a real file for DocuSign — making the .docx for that, the page is still there to review first."